A Data and Safety Monitoring Board (DSMB) is one kind of independent oversight body for a clinical trial; a safety monitoring committee and an independent safety monitor are other examples. The FDA clinical protocol template in Anthropic's clinical-trial-protocol skill notes that studies overseen by such a body may be required to submit expedited notification of serious adverse events (SAEs). The requirement may cover all SAEs or only those thought to be related to the study intervention.